# Questions and answers: why a Claude Code subagent started as a teammate

*I never asked for a team. Why did Claude Code launch a teammate?*

Agent teams, an experimental Claude Code feature that is disabled by default, are turned on in your setup. While they are on, any subagent that Claude names in the lead's session (the session coordinating the team) launches as a teammate. Claude can give subagents names on its own, so ordinary delegation can produce teammates.

*What is the difference?*

A subagent works within a single session and returns its result to the caller. A teammate is an independent Claude Code instance that communicates directly with other teammates.

*How do I get subagents back?*

Switch agent teams off by giving `CLAUDE_CODE_EXPERIMENTAL_AGENT_TEAMS` the value `0`:

```json
{
  "env": {
    "CLAUDE_CODE_EXPERIMENTAL_AGENT_TEAMS": "0"
  }
}
```

This entry goes in `settings.json`. If it is in your user settings, a `1` in project settings, local settings, a `--settings` payload or managed settings still takes priority.

*Do I have to restart?*

No. Saving the file makes Claude Code reapply settings-file `env` values to the session that is already running, and the variable is read again every time Claude spawns a subagent. The next subagent that Claude names launches as a subagent.

*Claude is still naming its subagents. Did the change fail?*

Names can continue to appear after the change. A name remains usable as a `SendMessage` address, and Claude gets each subagent's result once that subagent completes.